**Project extensions that Claude Code skips without offering a dialog**

Trusting a parent folder and then starting Claude Code interactively in a subfolder outside git can leave some project extensions inactive, with no trust dialog to switch them on. The same extensions are also ignored by `claude -p` and SDK sessions when the folder was never trusted. Three kinds need the exact folder trusted: hooks written in a project subagent's frontmatter, a project's `@skills-dir` plugin, and marketplace entries under `extraKnownMarketplaces` that the repository or an `--add-dir` directory supplies.